**My worker generates a chart, uploads it, and returns the link as an image in its tool result. The self-hosted Claude Managed Agents server answers with a 400. Why?**

The `url` source is the cause. Workers for a self-hosted Claude Managed Agents server can't return images or documents by URL, and the server rejects any worker tool result containing a `url` source with a `400` error.

Don't confuse this with the rule for user messages. There, a `url` source loads if the server calls the Claude API with no model gateway. Worker tool results get no such allowance, so change the worker so that its result no longer refers to the chart through a `url` source.